**My guess is that `/feature-dev` fills gaps in my request with sensible defaults and checks with me once the code is written. Is that how it goes?**

It's the reverse. The `/feature-dev` command in the Feature Development Plugin instructs Claude to identify all ambiguities, edge cases and underspecified behaviors, and to put specific, concrete questions to you rather than making assumptions. The timing is spelled out as well: questions come early, after Claude understands the codebase and before it designs the architecture. Claude is also told to wait for your answers before it proceeds with implementation.